**Can I introduce a new tool halfway through a conversation in the Anthropic Ruby SDK?**

Yes, with the `inline-tools-2026-09-15` beta. Put a `tool_addition` block in a `role: :system` message and define the tool by value:

```ruby
message = client.beta.messages.create(
  model: "claude-sonnet-5-6",
  max_tokens: 1024,
  betas: ["inline-tools-2026-09-15"],
  tools: [GetWeather.new],
  messages: [
    {role: :user, content: "What's 15 * 7?"},
    {role: :system, content: [{type: :tool_addition, tool: {type: :tool_definition, definition: Calculator.new}}]}
  ]
)
```

`GetWeather` and `Calculator` stand for your own tool classes. The `definition` accepts the same forms as an entry of `tools:`, goes out as the same tool definition, and its `tool_use` blocks get `parsed` in the same way. One limit applies: the tool runner, which is the SDK's automatic tool loop, never calls a tool defined like this. It calls only the tools passed in `tools:`.